**Knowing when an application must run a tool for Claude**

In the tool workflow covered by Anthropic's Claude Cookbook guide on retrieval augmented generation (July 2, 2024, evaluation set for Claude 3-era models), Claude requests a tool and the client runs it. After Claude decides that a tool would help answer a query, it builds a request for that tool. The application pulls out the input, runs the tool on its own side and returns the results to Claude. The signal that starts those client-side steps is a Claude API response whose `stop_reason` is `tool_use`.